**`client.beta.organization.connector_requests`: retrieve and list (Anthropic Python SDK, beta)**

`client.beta.organization.connector_requests` is the beta resource of the Anthropic Python SDK that holds an organization's connector requests, each identified by a `directory_connector_id`. `retrieve(directory_connector_id, **params)` returns a `BetaConnectorRequest` from GET /v1/organizations/connector_requests/{directory_connector_id}. `list(**params)` returns a `SyncPageCursor[BetaConnectorRequest]`, a page of such requests, from GET /v1/organizations/connector_requests. The example assumes that `client` is the SDK client.

```python
request = client.beta.organization.connector_requests.retrieve(directory_connector_id)
page = client.beta.organization.connector_requests.list()
```